**Are the plain "5" Claude models still OK to run?**

*With newer point versions out, I was told `claude-opus-5` and `claude-sonnet-5` must be deprecated by now. Same for Fable 5 and Mythos 5?*

None of the four is deprecated. All are Active, the status for models that Anthropic fully supports and recommends. Their tentative retirement dates fall in mid-2027: not sooner than June 9, 2027 for both `claude-fable-5` and `claude-mythos-5`, not sooner than June 30, 2027 for `claude-sonnet-5`, and not sooner than July 24, 2027 for `claude-opus-5`. "Not sooner than" sets a lower bound and is not a firm shutdown day. The dates apply on Anthropic-operated platforms, including the Claude API, while partner-operated Amazon Bedrock and Claude Models on Google Cloud (Google managed) follow their own schedules.